A dependency bot at a trail-mapping company flags an outdated chart and offers to update it. The chart runs the link that lets staff ask Claude about trail closures, and that link's page in **Organization settings > Tunnels** displays the banner "This is a beta tunnel".

In Claude Enterprise, an MCP tunnel with this banner can't be upgraded in place. It runs Helm chart 2 (or earlier) or the research preview's Docker Compose file, and the way forward is a new tunnel that replaces it. The old tunnel is kept working until the replacement is done.

The bot's update should be rejected and the old install's chart never changed. With Argo CD or `helm template`, nothing stops chart 3 from replacing that install. Chart 3 goes into a separate install, named `mcp-tunnel-3`, next to the old one.